Five minutes before a review, library systems coordinator Yuki clicks the "Reserve" button on her catalogue mockup. The button gets selected, but the next screen never appears, and she suspects the prototype is broken.

In Claude Design, clicking an element on the canvas while editing selects it. To run the prototype, Yuki presses Play above the artboard, the area that holds that screen. Her reviewers can do the same, since even "Can view" access lets people run a clickable artboard with Play.

If the artboard has no Play button, she asks Claude in the conversation to make it clickable. She can also include that in her first request next time by ending the prompt with "Make it clickable."